**Our chat UI has a Stop button that makes the Java backend quit reading Claude's stream. Afterwards we call the accumulator to save the reply, and it blows up. Bug?**

That is the defined behavior, not a bug. In the Anthropic Java SDK, `MessageAccumulator` builds the final `Message` from stream events, and it delivers one only after a complete read:

```java
Message message = accumulator.message(); // throws unless the stream was read to its end
```

When your Stop button ends the read early, the accumulator has no result to give, so the call throws. Make the call only on the path where the stream from `client.messages().createStreaming(params)` was consumed all the way, and skip it on the path where the user stopped the read.